The inference provider behind a self-hosted Claude Managed Agents server, meaning the service that the server calls to run the model, affects which features your agents can use. Web tools and fast mode are two examples of features that depend on it. This dependency comes in addition to the other differences between a self-hosted server and the hosted Managed Agents service.